**The task budget examples I've found are Python. What are the fields called in Go? A teammate also needs Java.**

Task budgets, the beta feature of the Claude Messages API that gives Claude an advisory token allowance for an agentic loop, use different casing across SDKs. Python writes `task_budget` inside `output_config`, and the total is `task_budget.total`.

* **Java and PHP:** `taskBudget` inside `outputConfig`, with the total at `taskBudget.total`.
* **C# and Go:** `TaskBudget` inside `OutputConfig`, with the total at `TaskBudget.Total`.

In Go you therefore set `TaskBudget` on `OutputConfig`, while your teammate sets `taskBudget` on `outputConfig` in Java. Both of you need a supported model and the `task-budgets-2026-03-13` beta header.